**`Authorization: Bearer` for Get Review Item on the direct Anthropic API**

The `Authorization` header carries the credential when Get Review Item, the beta Compliance API endpoint that reads a flagged message, is called at `https://api.anthropic.com`. The curl sample sends it as a bearer token:

```bash
-H "Authorization: Bearer $ANTHROPIC_API_KEY"
```

The credential needs the right access. In a Claude Console organization, use an OAuth token with the `flagged_messages:read` scope whose user or service account has the Admin role. A Compliance Access Key needs `read:compliance_review_items`; a key of a parent organization, or of an organization under one, can use `read:compliance_user_data` or `read:org_audit` instead.